**A credentials file that is ignored in favor of Google sign-in**

A multi-credential warning in the log, together with an unused service-account file, can mean that Claude Desktop on 3P has two credentials for Google Cloud's Agent Platform (formerly Vertex AI). With `inferenceVertexCredentialsFile` and `inferenceVertexOAuthClientId` both present and no credential kind chosen, in-app Google sign-in wins. An administrator who wants the file used has two fixes: take the OAuth client keys out of the configuration, or give the value `vendor-profile` to `inferenceCredentialKind`.